Tomás inherited a managed configuration from the previous desktop administrator. He changed the fixed proxy address for Claude, restarted the app, and saw traffic still follow the old routing rules. The file, it turns out, holds two proxy settings:

```json
{
  "egressProxyUrl": "http://proxy.example.com:8080",
  "egressProxyPacUrl": "http://wpad.example.com/proxy.pac"
}
```

Claude Desktop on 3P (1.44121.1 or later) lets an administrator pin a proxy with either key. `egressProxyUrl` names one proxy, and `egressProxyPacUrl` names a PAC (proxy auto-configuration) script that chooses proxies. When both are set, `egressProxyPacUrl` wins, which is why his edit changed nothing.

If Tomás wants the fixed address to apply, he removes `egressProxyPacUrl` from the configuration, then quits and reopens Claude Desktop, since the keys are read once at launch.